**Group access… in a plugin's menu on Claude Enterprise**

**Group access…** is the menu item that sets a plugin's availability for a user group on Claude Enterprise. To reach it, go to the **Inventory** tab of **Plugins & skills**, or to the **Plugins** page, in **Organization settings**, and open the menu at the end of the plugin's row. After selecting it, choose a group and its availability. **Default access**, in the same menu, is the availability for the whole organization.